**Spending a limited eval budget on a Claude cost migration**

Eval runs cost money, so a team lowering the cost of a Claude app has to choose what each run buys. In what follows, a cell is one model at one effort level, the incumbent is the configuration currently holding the lead, and the floor is the minimum acceptable quality.

**Before any cell is probed, get the noise bar.** Sampling alone can shift one eval pass by several points; a recorded small-set example moved about 8 points, ±6 across repeats. Two routes give the number: repeat runs of the incumbent config, or pass@k computed over results files you already have. The floor margin and the rule for promoting a cell to incumbent both need this figure.

**Know what one run of a cell buys.** It buys a pass or a fail against the floor, plus per-case telemetry: realized thinking tokens, output tokens and tool rounds. It does not buy a ranking. Two cells a few points apart on single runs remain unordered.

**If the whole budget is one or two cells,** look at the round-0 diagnostic. When it reads "exception class", go directly to the same-tier successor model at low effort. You knowingly accept that you may miss the inversion, the case where a higher tier turns out cheaper per run. Both conditions are needed, the tiny budget and that reading.

**If the app is already on a current-generation model with a tuned prompt,** you are in the other case where entering from the bottom of the grid is defensible. Sweep effort downward from the present setting, and reserve one run for the next tier up at low effort.